Dana is moving a task board from the OpenAI Apps SDK to the MCP Apps SDK. Her tools already carry declarations under the `openai/ui` key, and she assumes that people will be able to open the board in Claude directly with no further work.

Those declarations are global entry points. In Claude, entry points let people open an MCP App (interactive UI from an MCP server) from the **Artifacts** page without asking Claude for it, and pin it to the sidebar. When tools already declare global entry points under `openai/ui`, she should check what else each tool needs in Claude, which "Mark a tool as a global entry point" covers. Entry points also aren't available in every organization, they need a connector backed by a remote server, and a directory connector gets them only under a Verified listing.